**`limited` and `unrestricted` networking in Claude Managed Agents**

`limited` and `unrestricted` are the networking choices for a Claude Managed Agents environment, the sandbox config that sessions run in. `limited` is the preferred one: it opens only what the job needs, through settings such as `allowed_hosts`, `allow_package_managers` and `allow_mcp_servers`. `unrestricted` is reserved for agents that have to reach hosts nobody can list ahead of time. Whichever applies, write it into the environment explicitly and do not depend on the API default.